Viktor operates Claude Code runners in Kubernetes for a weather-data company. He shut the proxy off on purpose to see sessions refuse to start, and now a fresh runner pod is failing before it gets going. He wonders whether he broke something.

This is the expected result with Claude Code's self-hosted Agent Proxy (public beta). While the proxy is stopped, a new pod's init container fails first. So for a new pod, the stopped-proxy check passes when the session doesn't start and this command shows `Init:Error` or `Init:CrashLoopBackOff`:

```bash
kubectl -n claude-runners get pods
```

Viktor starts the proxy again afterward. The check belongs last and only while no other runner uses the proxy, because an outage can interrupt running sessions. It is skipped on runners that set `SELF_HOSTED_RUNNER_SKIP_AGENT_PROXY_CHECK=1`.